Claude keeps signing off summaries in a way nobody in the sales channel remembers requesting. The team's manager wants a list of places where that habit could have been set.

Four layers of instruction can apply in a Claude Tag channel in Slack:

- **Custom instructions** live in the instructions field on a scope's page in admin settings (**Slack**, workspace or channel), or behind the **Configure** link in a reply footer for the channel.
- **Bundle instructions** are written by an Owner or Claude Tag admin in the **Instructions** section of a bundle's page. A bundle is a set of access, and its instructions apply wherever it applies.
- **Channel memory** is written by anyone in the channel by telling Claude to remember something.
- The **task prompt** is the requester's own message.

The manager can check each layer in turn.